**Q: What kind of project makes a good first Claude Science pilot?**

Choose work where the value is obvious in the first session. That is the advice in Anthropic's Claude Science adoption roadmap, which gives three examples: a single-cell dataset that would otherwise take three weeks, a CRISPR screen analysis, and a literature synthesis ahead of a program review.

The choice is made in the foundation phase, the first of the roadmap's three phases, along with picking the pilot teams. In that phase the roadmap says to expect champions reporting back use cases and the first "this would have taken me three weeks" moments.